**Worked example: narrowing a token-counting job from a managed policy to a custom one**

A nightly job counts tokens through Claude Platform on AWS, the Anthropic-operated Claude API that uses AWS IAM for access control. During prototyping its role carried `AnthropicFullAccess`. The owner now wants fewer permissions.

**First, consider the other managed policies.** AWS publishes five for common access patterns, so a custom policy is optional. Besides `AnthropicFullAccess` there are `AnthropicLimitedAccess`, `AnthropicReadOnlyAccess`, `AnthropicInferenceAccess` and `AnthropicSelfHostedEnvironmentAccess`. The owner wants exactly one API action and chooses to write JSON.

**Second, work out what detaching the old policy removes.** `AnthropicFullAccess` had been supplying `sts:GetWebIdentityToken` and `sts:TagGetWebIdentityToken`, as `AnthropicLimitedAccess`, `AnthropicReadOnlyAccess` and administrator access also do. The gateway calls AWS STS as the role to get a JWT for Anthropic. A policy that allowed only `CountTokens` would therefore fail with a 403 `permission_error` naming the denied STS action.

**Third, grant both STS actions explicitly.**

```json
{
  "Version": "2012-10-17",
  "Statement": [
    {
      "Effect": "Allow",
      "Action": ["aws-external-anthropic:CountTokens"],
      "Resource": "arn:aws:aws-external-anthropic:*:*:workspace/*"
    },
    {
      "Effect": "Allow",
      "Action": ["sts:TagGetWebIdentityToken"],
      "Resource": "*"
    },
    {
      "Effect": "Allow",
      "Action": "sts:GetWebIdentityToken",
      "Resource": "*",
      "Condition": {
        "ForAnyValue:StringEquals": {
          "sts:IdentityTokenAudience": [
            "https://api.anthropic.com",
            "https://platform.claude.com"
          ]
        },
        "StringEquals": {
          "aws:CalledViaLast": "aws-external-anthropic.amazonaws.com"
        }
      }
    }
  ]
}
```

The conditions permit `sts:GetWebIdentityToken` only when the gateway makes the call and names one of Anthropic's two audiences. This version assumes SigV4 authentication. A role that authenticates with an API key also needs `aws-external-anthropic:CallWithBearerToken` in an Allow statement with `"Resource": "*"`, since that action does not bind to a workspace ARN.